**Questions and answers about Dovetail's tools for Claude**

*How many tools come with the Dovetail plugin on the Claude marketplace?*

There are nine. In the order that the marketplace listing gives them, they are `get_project_highlights`, `get_project_insight`, `get_insight_content`, `list_project_insights`, `get_data_content`, `get_project_data`, `list_project_data`, `get_dovetail_projects` and `search_workspace`.

*Which verbs do the tool names start with?*

Every name opens with one of three verbs. Six begin with `get_`: `get_project_highlights`, `get_project_insight`, `get_insight_content`, `get_data_content`, `get_project_data` and `get_dovetail_projects`. Two begin with `list_`, namely `list_project_insights` and `list_project_data`. A single tool, `search_workspace`, begins with `search_`.

*What does the plugin connect to Claude?*

Dovetail links Claude to the user's customer intelligence, which is the term that its listing uses. According to that listing, the connection puts real customer data behind every answer.

*What outcome does the listing claim?*

The headline on Dovetail's marketplace listing says that the plugin turns scattered feedback into decisions that are grounded in customer evidence. That statement is the listing's description of the plugin.

*Where is the plugin found, and how does the listing offer it?*

Dovetail appears among the plugins on the Claude marketplace, at claude.com/marketplace/plugins/dovetail. Below its headline, the listing carries a link labeled "Add to Claude," which opens in a new tab.